**Handing a live Claude Managed Agents session from one worker process to another (beta)**

Suppose a deployment replaces the process that was following a session whose agent uses dynamic workflows. Runs, the many-piece jobs the agent starts, may still be open, and the new worker must rebuild what the old one knew.

**Rebuild the open set.** Runs cannot be listed through any endpoint, so list the session's events, filtering `types[]` to `workflow_run.created` and `workflow_run.status_ended`. Created runs lacking an end event are open.

**Optionally read each run's state.** Include `workflow_run.status_running` and `workflow_run.status_idle` in the filter; the newest one, where present, tells running from idle. Treat "running" loosely. It does not show that a thread is busy, and a run that an interrupt paused might still report it.

**Pass along interrupt history.** If the old worker interrupted the session and a run ended since the last idle that counted, no idle counts until one arrives after the next `user.message` or `user.define_outcome`. For idles caused by other client requests after a run ended, wait for the next idle. Where no run ended, such an idle is handled normally.

**Resume the standard loop.** A fresh client opens the stream and then sends its task; the new worker has no task to resend and rejoins the stream. It adds runs on `workflow_run.created`, removes them on `workflow_run.status_ended`, keeps them after `workflow_run.error`, and answers custom tool calls with `evaluated_permission` `allow`. `budget_reached` and `retries_exhausted` idles need code of your own.

**Exit correctly.** Stop on session termination, or on the first counting `session.status_idle` with `stop_reason` `end_turn` while the open set is empty. A paused run stays in that set.